An identity token that stays valid for more than 3600 seconds is rejected by Anthropic's default settings, so an Idira Secure Workload Access (SWA) setup for the Claude API has to issue shorter JWT-SVIDs, the tokens carrying a SPIFFE ID. Two more SWA conditions apply: the workload's host runs the SWA Agent, and a node group in the trust domain gives the workload its SPIFFE ID. The lifetime is controlled on the trust domain by `jwt.token_ttl`, set to `3600` or lower.